The "Hard Routing Guardrail (Read First)" in the `build-zoom-video-sdk-app` skill of the partner-built Zoom plugin, held in Anthropic's knowledge-work-plugins repository, gives Claude routing rules. A request for custom real-time video app behavior, which it illustrates with topic/session join, custom rendering and attach/detach, is to be routed to the Zoom Video SDK. The guardrail also says: "Do not switch to REST meeting endpoints for Video SDK join flows."